How should a newly retired couple's savings be allocated? An associate advisor at a small practice is weighing that decision and wants to see what a large fund manager's ready-made portfolios and research have to offer while she works in Claude.

Claude for Financial Advisors, released by Anthropic as a suite of connectors and workflow skills, includes a Vanguard connector. Connectors let Claude access the custodians, asset managers and wealth technology providers that advisors rely on. The Vanguard connector brings information on Vanguard's model portfolios and advisor investment solutions into Claude.

That lets her draw on Vanguard's research, portfolio construction and asset allocation expertise when making decisions for the couple. The decision remains hers: Anthropic states that investment recommendations stay subject to human review and approval.